**Q: Setting up two agents on Claude Managed Agents: a routine report writer and a very demanding, long-running one. Same model for both, or different?**

They can differ, since the model is one of the settings in each agent config, next to tools, skills and the system prompt. For the report writer, use `claude-opus-5-6`, which is the default choice for a Managed Agents agent. For the second agent, ask whether its job is among the hardest long-horizon work you have. If it is, that is the case Claude Fable 5.2 is kept for, and its model ID is `claude-fable-5-2`. If the job doesn't reach that level, it gets `claude-opus-5-6` like the first one.